"Low — would require both X and Y to fail simultaneously" shows what a likelihood rating should look like: one of Low, Medium or High, with the reason stated, as opposed to a "vibes rating". Severity uses the same scale and also needs a reason, as in "High — regulatory fine + class action exposure + press". The scenario being rated has to name the specific events that lead to harm, where a bare label such as "data breach" would not do. These standards come from feature-risk-assessment, part of the `product-legal` plugin in Anthropic's `claude-for-legal` repository.